**Key disabled 20 minutes ago and my Claude API calls still go through. Did the attachment fail?**

I was testing our setup in AWS KMS and expected errors by now.

**Answer:** Successful calls at the 20-minute mark are normal. A customer-managed key (CMEK) is the key you hold in AWS KMS, Google Cloud KMS, or Azure Key Vault and attach to a workspace in the Claude Console. On Claude Platform, once that key has taken effect, requests can keep succeeding for up to an hour after you revoke or disable it. After that, requests to the workspace fail.

Check the condition as well: a key attached to a workspace that already serves traffic can take up to a day to take effect. CMEK access comes through Enterprise Frontier Safeguards (beta) or Enterprise Data Controls.